Exploring audience demographics is one of the uses named in a Claude marketplace listing for a market intelligence plugin, and two tools carry that word: get-websites-demographics-agg and get-websites-traffic-by-demographics-agg. Related audience tools are named for geography (get-websites-geography-agg), interests (get-websites-audience-interests-agg), overlap (get-websites-audience-overlap-agg) and deduplicated audience (get-websites-deduplicated-audience). All six are part of the Similarweb plugin for Claude.